A university expanding services for students affected by sexual violence was unsure exactly when it would be ready, which William Bondurant said is normally a problem for development timelines. His organization, RAINN (the Rape, Abuse & Incest National Network), where he is CTO, was able to move on the university's schedule. Its principal engineers had Claude Code build the connectors, and full WhatsApp, text and phone crisis support went live within a week, a pace Bondurant said he couldn't otherwise have delivered.